# The life of a Claude Enterprise MCP tunnel install, stage by stage

Certificates matter at several moments in the life of a tunnel stack, the software deployed for an MCP tunnel in Claude Enterprise. Two items are involved: a certificate authority (CA), and a server certificate, which belongs to the stack's proxy. Three options govern them: setup token, your own CA, and your own server certificate.

## Installation

A new install takes one of two setup paths, followed from the start. The Helm path serves Helm itself as well as Argo CD, `kubectl apply` and Kustomize. The Docker Compose path deploys on a Linux host.

## Server certificate renewal

Either the stack's setup component or your team issues and renews the proxy's certificate. The setup component does so under the setup token and under your own CA. Under your own server certificate, and only there, you are the issuer, so checking and renewing the certificate falls to you as well.

## CA expiry

This stage is the same for everyone. Whichever of the three options is in use, you replace the CA in time. That includes the setup token, even though the setup component created the CA in that case.

## A change of option

Requirements can shift after the stack is running, for example when a team on a setup token later wants several clusters to share one CA. The certificate option of a running install is changed by performing a second install, which replaces the first.